A plant's CMMS, MES, historian, quality system, planning tool, or a different ERP or CAD system feeds Anthropic's Claude for Manufacturing plugin through a scheduled export into a folder for as long as it is unconnected. Limble is one system that publishes an MCP server of its own. To find the best available path and get either setup steps or an export specification written for IT, the user names the system or says "connect our CMMS". The skill that picks up that request is `custom-connector`.